**Porting an automated Claude agent loop to another language**

A team moving a tool-using Claude agent between SDKs needs the equivalent call that runs tools and repeats requests on its behalf. The path always goes through beta, then messages. Go code calls `client.Beta.Messages.NewToolRunner()`, and C# code calls `client.Beta.Messages.ToolRunner()`. Java chains methods as `client.beta().messages().toolRunner()`, while PHP writes `$client->beta->messages->toolRunner()`. TypeScript has `client.beta.messages.toolRunner()`, and Python has `client.beta.messages.tool_runner()`. All six are the Claude SDK tool runner.